Proxy metrics are permitted in `/claude-api hillclimb` under set conditions. A behavioral proxy, meaning a scored behavior that substitutes for the real outcome of a Claude-powered app, fits the case where the real outcome is too expensive to measure every round. Two obligations come with it. The proxy is declared up front, before iteration begins, and the winning variant is run once on the real eval at the end.